A new hire who needs day-to-day guidance goes to the manager, and one with questions or a need for help on culture and navigation goes to the onboarding buddy. Tool access and equipment belong to an IT contact, while benefits and policies belong to an HR contact. These four people and their purposes form the Key Contacts table in the output template of `/onboarding`, a skill in Anthropic's `human-resources` plugin within the anthropics/knowledge-work-plugins repository on GitHub.